**Q: We found two revisions of the same drawing on the floor while writing up a bad part. My understanding is that the Claude for Manufacturing NCR skill records both rather than just picking one. Correct?**

Yes. When two revisions of the print are in circulation, the `ncr-writeup` skill in Claude for Manufacturing puts both revisions into the nonconformance report (NCR) and states which one the part was built to. The skill does not treat the second revision as clutter to be tidied away before the write-up. In its own words, "This is often the finding rather than a nuisance," so the existence of two revisions may turn out to be the very thing the NCR needs to report.